Clay is listed among the plugins in the Claude marketplace on claude.com, under the tagline "Find prospects. Research accounts. Personalize outreach". Its listing invites users to prospect with Clay inside Claude, which it describes as running deep company and contact research without leaving the conversation. An "Add to Claude" link appears on the listing page.